Late in a long research session, Helen, a graduate student, sees something odd in Claude Code. Web lookups keep appearing in the conversation but seem to accomplish nothing, and Claude's answer mentions that it relied on what it had already found. She suspects her network is down.

This pattern is what the search limit looks like. An interactive terminal session allows 200 calls to the WebSearch tool. While a session is at that limit, searches show up as calls that did nothing, and Claude Code tells Claude to carry on with the information gathered so far and to say so in its answer. Helen has three ways to get more searches: raise the cap with `CLAUDE_CODE_MAX_WEB_SEARCHES_PER_SESSION`, wait for the limit to refill on v2.1.290 or later, or start a new conversation.